**I'm reviewing a pull request that adapts the "deny batch inference" IAM example for Claude Platform on AWS. What should be in it, statement by statement?**

The example uses `"Version": "2012-10-17"`, assumes SigV4 authentication, and has four statements. Action names without `sts:` take the `aws-external-anthropic:` prefix.

1. Allow `CreateInference`, `CountTokens`, `GetModel`, `ListModels` and `GetWorkspace` on `arn:aws:aws-external-anthropic:*:*:workspace/*`.
2. Allow `ListWorkspaces` and `sts:TagGetWebIdentityToken` on `"*"`.
3. Allow `sts:GetWebIdentityToken` on `"*"`, conditioned on `aws:CalledViaLast` equal to `aws-external-anthropic.amazonaws.com` and `sts:IdentityTokenAudience` matching `https://api.anthropic.com` or `https://platform.claude.com`.
4. Deny `CreateBatchInference`, `GetBatchInference` and `ListBatchInferences` on `"*"`.

The result permits real-time inference and blocks batch processing. If the principal authenticates with an API key, check that `CallWithBearerToken` was added to the second statement.